Two MCP servers support a landscaping company's crew-dispatch agent. The new one only needs proof of which agent is calling. The older one still demands its stored credential and should learn the agent's name as well. Self-hosted Claude Managed Agents handles both through the agent's MCP server entries, using an agent token, a short-lived JWT that the server signs to name the agent.

For the new server, `auth` sends the token in place of a vault credential:

```yaml
mcp_servers:
  - type: url
    name: tickets
    url: https://mcp-gateway.example.com/tickets
    auth:
      type: agent_token
      audience: https://mcp-gateway.example.com
```

For the older server, `agent_token_header` takes the place of `auth`, and both the token and the vault credential are sent:

```yaml
    agent_token_header:
      audience: https://mcp-gateway.example.com
```

In both forms, `audience` names the receiver that the token is meant for.